`anthropic_beta_vault` and `anthropic_beta_vault_credential` manage Managed Agents vaults and the credentials in them through Anthropic's Terraform provider (beta). They sit beside `anthropic_beta_environment` for environments, `anthropic_beta_deployment` for deployments and `anthropic_skill` for skills, in addition to the agent and memory types. Sessions are outside the provider's reach, because Terraform doesn't create them. A session begins when the application starts it, or when a deployment starts one on its schedule.